**GitHub MCP server: declaration and abilities**

The GitHub MCP server lets an agent in Claude Managed Agents (beta) create branches, commit changes and push them, and it is the connection used for making pull requests. The agent definition declares it by URL, with no authentication token, as in this Python fragment:

```python
mcp_servers=[
    {"type": "url", "name": "github", "url": "https://api.githubcopilot.com/mcp/"},
],
```

While the agent opens the pull request, the session event stream lets the developer stream events and steer it.